Order matters when a platform built on Claude prepares to offer its customers zero data retention (ZDR) on Covered Models under Legacy ZDR. Terms come before the rest of the setup, and each model has required steps with dates that Anthropic supplies. A platform that reaches Claude through a cloud platform, has already signed ZDR terms outside the portal, or cannot find the terms there should talk to its account team before going further. Otherwise it goes to portal.anthropic.com and accepts the Platform Zero Data Retention terms.